Passing security review is the aim Anthropic gives for a set of controls it offers organizations using Claude. Access is handled by single sign-on (SSO/SAML) and domain capture, directory sync (SCIM) and role-based access control. Compliance items are SOC 2, ISO 27001, GDPR and CCPA compliance, a Compliance API and a HIPAA-ready offering. The rest are usage analytics and reporting, spend controls, data retention controls, and audit logs and OpenTelemetry monitoring. Only Claude Enterprise currently has audit logs and data retention controls. The full list appears on Anthropic's Claude enterprise solutions page.